Anthropic courses are self-paced, which lets a team take them on their own time. For a Claude Cowork rollout, Claude Academy recommends sending the course catalog along with the launch announcement so that everyone has a place to keep learning. Sharing the courses is one of the four training activities listed on the "Set up and govern Cowork" page.